**Worked example: one summarizer service, two Kubernetes clusters, two kinds of token**

A summarizer service calls the Claude API from two self-managed Kubernetes clusters. The production cluster runs SPIRE, the open-source reference implementation of the SPIFFE workload identity standard. The staging cluster does not. Both deployments should authenticate through Workload Identity Federation (WIF), which accepts identity tokens from the team's own provider. Which identity does each one present?

*Production.* SPIRE Agent issues each registered pod a JWT-SVID, a signed JWT whose `sub` is the pod's SPIFFE ID. With the default path scheme of the `ClusterSPIFFEID` resource in spire-controller-manager, the ID looks like `spiffe://prod.example.com/ns/inference/sa/summarizer`. The team sets the federation rule's `subject_prefix` to that full ID with no trailing `*` and requires an `audience`. A prefix of `spiffe://prod.example.com/*` would match every workload in the trust domain, and a rule with no `audience` matcher would accept JWT-SVIDs requested for unrelated relying parties.

*Staging.* No SPIRE deployment exists here to issue JWT-SVIDs. Federation is still available, since WIF does not depend on SPIFFE. The staging pods authenticate with the cluster's own projected service account tokens, the route meant for a self-managed cluster that lacks SPIRE.

*A later addition.* If a third caller arrives whose identity lives in Okta, WIF accepts that too, in the form of an Okta service application identity.

| Caller | Provider | Identity presented |
|---|---|---|
| Production pods | SPIRE | JWT-SVID |
| Staging pods | Self-managed Kubernetes | Projected service account token |
| Third caller | Okta | Service application identity |